Ten minutes remain before standup, and a developer at a beekeeping supply store has changed two things on her hive-equipment advisor: she shortened its instructions and removed a tool. She needs to know whether the agent still behaves as she expects. For Claude Managed Agents (beta), the quickest check is a test session in the Claude Console's inline session runner, a tester built into the page where agents are configured. It is the fastest way to confirm that a system prompt and a tool selection produce the expected behavior. She starts the session right after configuring, sends the questions customers usually ask about frames and smokers, and follows the event stream without leaving the page. If the result is off, she can iterate on the configuration interactively and test again. The Console agent builder is in beta on every model.